A parser at a pharmacy inventory platform crashes on a message from Anthropic because it reads the first entry of a list that turns out to be empty.

The file is a Safety Notice from Enterprise Frontier Safeguards (beta). Its `case_ids` field lists the Safety Cases (investigation requests) that the notice is about, and an empty list is valid: it means the organization as a whole.

The parser's model needs these fields:

- `schema_version`
- `id`, which starts with `rvn_` and names the file
- `case_ids`
- `kind.type`, which is `response_requested`, `warning`, or `question`
- `created_at`
- `message`, up to 2,000 characters
- `respond_by`, which can be `null`

The type is nested in an object:

```json
"kind": { "type": "response_requested" }
```

The `message` text never quotes a Transcript, the stored copy of a prompt and response, so reviewers read the conversation in the Transcript itself.